`CH-prefers-color-scheme`, `lastActiveOrg`, `console-sidebar-expanded` and `user-sidebar-visible-on-load` are first-party cookies that Anthropic uses for preferences, and each lasts 1 year. `CH-prefers-color-scheme` applies to anthropic.com, claude.ai and console.anthropic.com. Both `lastActiveOrg` and `console-sidebar-expanded` apply to anthropic.com and claude.ai, while `user-sidebar-visible-on-load` applies to claude.ai only. They are necessary cookies, so they cannot be refused.